**Checklist, please: which claims and header values must a receiver validate on a self-hosted Claude Managed Agents agent token?**

A receiver is the MCP server or gateway that gets the signed JWT naming the agent. After the signature verifies, it should require every one of these:

- `iss` is the same as the issuer URL where the public keys are published.
- `aud` is the same as the receiver's own audience, for example `https://mcp-gateway.example.com`.
- `exp` lies in the future.
- `iat` does not lie in the future.
- `typ`, which is in the token's header, is `agent+jwt`.
- `token_use` is `agent`.

Refuse the request if any item fails. Passing them all is still not enough, because an access rule must also allow the token's `agent_id`.